**Getting custom tools to an agent**

Once a developer has written tools such as `my_tool` and `another_tool` with the `@tool` decorator, two steps hand them to an agent in the Claude Agent SDK for Python. The tools are first grouped into an MCP server that carries a name and a version, and that server is then listed under a key in `ClaudeAgentOptions(mcp_servers=...)`. The grouping step is a call to `create_sdk_mcp_server`.

```python
from claude_agent_sdk import ClaudeAgentOptions, create_sdk_mcp_server

my_server = create_sdk_mcp_server(
    name="myserver", version="1.0.0", tools=[my_tool, another_tool]
)
options = ClaudeAgentOptions(
    mcp_servers={"myserver": my_server},
)
```